# Deciding Review Gates for a Law School Clinic

Supervising attorneys who run `/legal-clinic:build-guide`, a skill in the legal-clinic plugin of `anthropics/claude-for-legal`, are asked which work product needs their review before it goes to a client and which students can send directly. Each answer is a review gate. The default is that everything client-facing needs review. The following questions sort each kind of work product.

**Is it a client letter with substantive advice or bad news, a draft filing to a court or agency, or a status update to a court?** There is no choice to make. The skill treats these three gates as non-negotiable and marks each "always supervisor — cannot override."

**Is it an intake summary?** Three options are available: the supervisor reviews it at case rounds, the supervisor reviews it before the client sees it, or the student keeps it.

**Is it an internal memo?** The supervisor reviews it, or the student keeps it.

**Is it a routine client letter?** Appointment letters, document requests and brief status letters can be reviewed by the supervisor or sent directly by the student.

**Is it the research-start roadmap?** The student works from it directly.

**Does it come from another plugin's skill?** A separate step handles that. The skill offers to wrap outside checks (defined terms, document consistency, section references, research verification) in supervision: the student runs the check, the output flags uncertainty for the supervisor's review, and nothing goes out without sign-off. For every skill the supervisor names, the guide records the skill's name, when students should use it, and one supervision wrapper: always reviewer, only when flagged, or never without supervisor.